**Routing an agent's outbound traffic through a host proxy**

To have a containerized Claude Code or Agent SDK agent's traffic checked against a domain allowlist, logged, and supplied with credentials, run a proxy on the host and expose it to the container as a mounted Unix socket. Keep the allowlist to domains the agent really needs, because every allowed domain is somewhere it can send data. Direct connections to other hosts and DNS lookups then need to fail inside the container, and the Docker option that makes them fail is `--network none`.

```bash
docker run -v /var/run/proxy.sock:/var/run/proxy.sock:ro \
  --network none agent-image
```